A developer who wants to add Zoom co-browsing to a website starts by creating a Video SDK App in Zoom Marketplace, using a Zoom Workplace account that has SDK Universal Credit. The credentials for co-browsing are then found on the app's Cobrowse tab. The path runs through Video SDK because, as the zoom-cobrowse-sdk skill notes, the Zoom Cobrowse SDK is a Video SDK feature, with no standing as a separate product.